**Intervention Contraindications and Cardiovascular exclusions (clinical-trial-protocol skill)**

Intervention Contraindications, an exclusion category in the clinical-trial-protocol skill (Anthropic's anthropics/healthcare repository), includes hypersensitivity or allergy, a prior severe reaction, and conditions that preclude safe administration. Device trials add anatomical contraindications, and drug trials add class-specific ones, such as autoimmune disease for immunotherapy. The skill's Cardiovascular category lists uncontrolled hypertension with a defined threshold; recent myocardial infarction (MI), unstable angina or coronary artery bypass grafting (CABG); and significant arrhythmia or QTc prolongation.